Felipe publishes an MCP server for podcast editors. Some users run it on their own computers and others connect to a hosted copy at a URL. He can't know in advance which setup a given user has, and he needs one rhythm of check-ins for his slow export tool that is safe for both.

The check-ins are progress updates, and they should go out well under five minutes apart. Claude Code ends a tool call when the tool reaches the idle timeout, the limit on time without an update or a result. Its defaults are five minutes over HTTP and 30 minutes over stdio. Designing for the shorter one covers both, so the tool won't time out on either connection.

That spacing covers Claude Code only. The Claude app limits a call's total time, to four minutes for a remote MCP server on web and desktop.